`GET /api/oauth/usage`, the request that Claude Desktop sends to an LLM gateway to learn a user's limits, should not be forwarded to a model provider. A provider's answer isn't about the user. The gateway handles the request itself: it answers `200` with that user's limits as JSON, or `404` to show no limits.